**CI runners that start from different setups**

Kwame looks after a fleet of CI machines. The same Claude Code step loads a plugin on one runner and an extra MCP server on another, and he wants them all to begin alike.

Adding the `--bare` flag to the `-p` command solves this. It skips auto-discovery of hooks, skills, plugins, MCP servers and the CLAUDE.md file. Claude is left with the Bash, file read and file edit tools, plus whatever Kwame passes with a flag such as `--settings` or `--mcp-config`. Every machine then starts from the same setup, and startup is faster.

```bash
claude --bare -p "summarize the changes in this diff"
```

One step comes first: bare mode does not use the subscription login, so `ANTHROPIC_API_KEY` must be set on each runner before the command runs.